**What a Claude Code worktree shares with the main checkout**

A worktree is a separate working directory that has its own files and its own branch. In Claude Code it still shares four things with the main checkout, each under its own conditions: the repository's `.git` directory, plugins installed at project scope, permission approvals, and untracked skills, agents and commands. For example, project-scope plugins load in a CLI session only when the worktree's `.claude/settings.json` enables them. The way the worktree was made has no effect on this sharing: it holds for one created with `claude --worktree` and for one created with `git worktree add`.